**Five, five and three: counting Claude API federation operations**

Thirteen operations cover workload identity federation management in the Claude API, split five, five and three. The group of three is add, list and remove, and it applies to the workspaces of a federation rule. The set of five is create, list, get, update and archive, and it appears twice, once for federation issuers and once for federation rules. These thirteen are the Federation endpoints under `/v1/organizations/`.